Four tools make up the tool list of the MCP server that brings Informatica's CLAIRE discovery skills to AI agents: `request_upload_url`, `master_data_explore`, `get_skill_execution_updates` and `data_explore`. The server offering them handles data exploration and MDM entity discovery in IDMC, and the Claude marketplace on claude.com lists it as Informatica Data Exploration.